Placing `.with_raw_response` between `client.messages` and `.create(...)` changes what the Anthropic Python SDK returns from a Claude API call. The result is a raw response that gives access to HTTP headers and other response metadata. A single header is read by name with `raw.headers.get(...)`, as shown here for `request-id`.

```python
import anthropic

client = anthropic.Anthropic()
raw = client.messages.with_raw_response.create(
    model="claude-opus-5-6",
    max_tokens=1024,
    messages=[{"role": "user", "content": "Hello"}],
)
print(raw.headers.get("request-id"))
```